**Q: Our team has worked with Amplify Gen 2 for a while. As I understand it, the AWS Amplify plugin on the Claude marketplace has guided help for things like auth and GraphQL on Gen 2. Correct?**

Correct. The plugin's marketplace listing says: "Build full-stack apps with AWS Amplify Gen 2 using guided workflows for authentication, data models, storage, GraphQL APIs, and Lambda functions." Authentication and GraphQL APIs are therefore two of five named workflow areas, alongside data models, storage, and Lambda functions. The same listing separately describes deploying and hosting with AWS Amplify Gen 3, and it notes that existing Amplify Gen 2 projects are also covered.